**Workflow run ended with `program_error`, no reason given. I suspect rate limits. Where do I look?**

Read the events of the threads that failed. In Claude Managed Agents (dynamic workflows, beta), a run executes an agent-written program across session threads. A thread fails when retries for a rate-limited or overloaded model request run out, which shows up on its own stream as a `session.error` of type `model_rate_limited_error` or `model_overloaded_error` with `retry_status.type` equal to `exhausted`.

Should the workflow allow that failure to end the run, the run finishes with `program_error`, and that result doesn't identify the cause. The run's threads are the ones carrying its `workflow_run_id` in the session's thread list.